**The Study Population Section in Anthropic's Clinical Trial Protocol Skill**

Anthropic's GitHub repository anthropics/healthcare contains the clinical-trial-protocol skill, a Claude Code skill that drafts preliminary protocols for drug and device trials. Its Step 2 subskill, Clinical Protocol Foundation (`references/02-protocol-foundation.md`), tells Claude to generate Section 5, Study Population. The instructions call this "a critical section requiring detailed criteria" and set it at about 200 lines.

Five subsections make up Section 5, each with a line target:

| Subsection | Lines |
|---|---|
| 5.1 Inclusion Criteria | 100 |
| 5.2 Exclusion Criteria | 60 |
| 5.3 Lifestyle Considerations | 20 |
| 5.4 Screen Failures | 20 |
| 5.5 Strategies for Recruitment and Retention | 30 |

The longest subsection, 5.1, holds 10-15 numbered, detailed inclusion criteria. They address diagnosis or disease, age, performance status, organ function and laboratory values, prior treatment, contraception, pregnancy testing, and consent and compliance. Life expectancy and tissue or biomarker requirements appear only if applicable. Another 3-5 criteria are specific to the disease or intervention.

Subsection 5.2 has fewer lines but more items: 15-30 numbered exclusion criteria spread over ten categories. These are prior therapy (3-5), active infections (2-3), pregnancy/nursing (1), intervention contraindications (3-5), cardiovascular (2-3), other comorbidities (3-5), concurrent medications (2-3), other malignancies (1-2), lab/functional (1-2) and logistical (1-2).

Subsection 5.4 deals with people who do not pass these lists. The skill defines a screen failure as a participant who consents but does not meet eligibility. The protocol is to state that each screen failure is documented with its reason and reported to the institutional review board (IRB) and in study records. It must also say whether re-screening is allowed and under what circumstances.

The skill's README warns that generated protocols are preliminary and do not constitute official FDA or IRB determination or approval.